**Manual tool-use agent loop in the Anthropic Python SDK**

A manual tool-use loop appends each Claude API response to `messages` as an assistant turn, collects the blocks whose `type` is `"tool_use"`, and stops when there are none. Otherwise it appends one user message holding a `tool_result` block per call. `execute_tool` is the application's own dispatcher:

```python
for _ in range(6):
    r = client.messages.create(model=MODEL, max_tokens=2048, tools=TOOLS, messages=messages)
    messages.append({"role": "assistant", "content": r.content})
    calls = [b for b in r.content if b.type == "tool_use"]
    if not calls:
        break
    messages.append({"role": "user", "content": [
        {"type": "tool_result", "tool_use_id": tu.id, "content": execute_tool(tu.name, tu.input)}
        for tu in calls
    ]})
```